`Plugin contains a top-level bin/ directory` is the start of the error message claude.ai gives when it rejects a plugin distributed through organization settings. By default, any plugin with a top-level `bin/` directory is rejected, whether it arrives by marketplace sync or by direct upload to **Plugins & skills** or **Plugins** in **Organization settings**. On marketplace sync, organization sync rejects that plugin and syncs the rest of the marketplace.